An agent called `my-plugin:review:security` in Claude Code tells you where its file lives. Read the colon-separated parts as a path: `my-plugin` is the plugin, `review` is a subfolder, and `security` is the file name. With no frontmatter `name` or manifest entry altering it, the file is `agents/review/security.md`. This form is the agent's scoped name. It lets a plugin author group subagents by topic, because Claude Code searches the subfolders of `agents/` recursively and adds one segment for each subfolder it passes through.